**Which Claude API feature fits hits from a product catalog search?**

A shopping assistant queries its own catalog index, gets back the best matches, and wants Claude's reply to point to the matches it relied on. This is a RAG (retrieval-augmented generation) setup, where retrieval happens in the developer's pipeline and the results are handed to the model. The Claude API lets such results be sent as first-class content blocks that come with citation support built in. The feature that provides this is called search results.